**Q: My team keeps asking the same questions in Slack and someone has to go dig through docs every time. Can Claude help with that?**

Yes, that is one of the jobs of Claude Tag, which you use in Slack by mentioning `@Claude`. It finds answers in the docs connected to a channel and replies in the thread where you asked. Typical uses are looking up a policy, checking a runbook, recovering a prior decision, and answering from the Slack channel alone. Searching outside sources such as Google Drive, Notion or Confluence requires the channel to have a connection to them. Questions that Claude can answer from the channel's own history need no connection.